**Several SEO analyses in one conversation**

Turning complex search engine optimization (SEO) metrics into "actionable insights" can take more than one analysis, and one Claude marketplace plugin is described as letting Claude bring several together in the same conversation. Clarifying questions and cross-referenced data points are part of that process. The claim is made in the listing for the Ahrefs plugin, and the analyses being combined are Ahrefs analyses.